After adding a custom bar to the bottom of Claude Code, a data analyst named Wen notices that the `? for shortcuts` reminder has vanished, along with the prompt to `hold space to speak`. She worries that her script has overwritten part of the interface.

The missing hints are expected behavior. The bar she added is the Claude Code status line, which displays whatever a configured shell script prints. It renders in its own row above the built-in footer badges and does not replace them, so those badges remain in place. What changes is that, with a custom status line configured, Claude Code stops showing some footer hints. The `? for shortcuts` text is one, and the `hold space to speak` hint for voice dictation is another.

Wen does not need to fix her script. If she would rather have no custom status line, running `/statusline delete` removes it.